A Claude plugin is a folder that packages skills, MCP connectors, commands, and agents in any combination, so that people add them together instead of one at a time. Not every kind of component has to be present. A developer whose product has a remote MCP server can build the plugin around that server, pairing the connector with a skill that tells Claude when and how to do a task. A plugin that contains only a skill and no connector is equally valid.